For a joint renovation project, an interior design studio plans to open its project channel in Slack to a contractor's workspace. The studio's developer has a list of the tools that Claude can use in that channel and treats the list as fixed.

It won't necessarily stay accurate. Claude's tools there come from Claude Tag Bundles: named sets of access, such as connectors, repositories and plugins, attached to a Slack channel or to a whole workspace. Sharing a channel with another workspace changes which Bundles apply in it.

The developer should treat the share as an access change and work out again which Bundles apply afterward, including any that reached the channel through a workspace attachment. A channel's members can use its Bundles through Claude. The Claude Tag API that manages attachments is in beta and available to Claude Enterprise organizations only.